**What admin controls come with Claude for Government?**

Claude for Government, Anthropic's FedRAMP High authorized product, has its own admin portal. According to Anthropic, that portal provides SSO (single sign-on), SCIM, seat tiers, spend caps and an audit log. Administrators in Claude for Government also choose which Claude models each user can access, and its connectors, including Microsoft 365, are admin-managed. Anthropic lists these controls separately from those of Claude Enterprise, and it notes that the two products are not at full feature parity, so an agency should check the Claude for Government portal's own list rather than the Enterprise one.